**Decision guide: which governance policy answers the question?**

Anthropic's Enterprise AI Transformation Guide describes an AI governance framework with several components. Three of them, access controls, usage guidelines and compliance protocols, map to questions about people, purposes and regulation.

**Is the question about who may use an AI system, or which data a person may reach?**
That belongs to access controls. The guide's mechanism is role-based permissions, meaning permissions tied to a role. Two factors shape them: the job's responsibilities and the information's sensitivity level.

**Is the question about whether a particular use is allowed?**
Look to the organization's usage guidelines, which spell out acceptable applications and state prohibitions explicitly. The guide's examples of prohibited uses each carry a condition worth noting:

- Processing personally identifiable information is prohibited *in public AI models*.
- Making employment decisions is prohibited *without human oversight*.
- Generating content is prohibited where it *could expose the organization to legal liability*.

**Is the question about regulators?**
Compliance protocols handle it. Their role is to make sure AI use satisfies regulatory requirements in every relevant jurisdiction. The guide cites GDPR in Europe as one example, and industry-specific regulations in healthcare and financial services as others.

**Is the question about when to start this work?**
The guide's position is that timing affects the outcome. It holds that an organization's AI transformation will be more successful over the long term the earlier governance and compliance become priorities.